**Q: Users of our trivia bot hate waiting. Which effort setting keeps replies snappy on the Sonnet models?**

That depends on which Sonnet you run. Effort is the `output_config.effort` field in the Claude Messages API, and lower levels give up some capability in exchange for faster, cheaper responses.

For chat and other work where latency matters, start Claude Sonnet 5.5 at `medium` or `low`. On Claude Sonnet 5 and Claude Sonnet 4.6, `low` is the level meant for high-volume or latency-sensitive workloads, and it suits chat and non-coding uses where quick turnaround is the priority. A trivia bot fits that description. Each of these three models defaults to `high` on the Claude API, so leaving the field out gives you a slower level than any of these recommendations.